**Design note: keeping a history of Security posture snapshots**

The Compliance API endpoint `GET https://api.anthropic.com/v1/compliance/organizations/{organization_id}/security_posture` evaluates most of an organization's security controls at the moment of each request. Our tool stores each response so that it can show what changed between runs.

*Snapshot table.* One row holds the envelope: `organization_id` (the UUID), `evaluated_at` (the single RFC 3339 UTC time at which all controls were evaluated), and `comments_status` (whether attestation comments were read). We skip `type`, which is always `security_posture`. Every snapshot has child rows, because `controls` is never empty.

*Control table.* The columns mirror the nine fields of an entry: `id`, `display_name`, `section`, `setting_name`, `status`, `rating`, `current_value`, `desired_state`, and `attestation`. All nine are present in each entry, with `null` standing for no value, so a missing key signals a fault in our loader.

*Join key.* Rows are matched across snapshots and organizations on `id`, which never changes and is shared by all organizations. We store `display_name`, `current_value`, and `desired_state` for display only, since their English wording can be revised.

*Change detection.* We track both `rating`, the result, and `status`, the reason from which the result follows. A move from `passed` to `failed_check_accepted_risk` leaves `rating` at `passed`, and only `status` reveals it.

*Ordering.* Times have six fractional digits or none, so `evaluated_at` is parsed before sorting:

```python
from datetime import datetime

def parse_time(value):
    return datetime.fromisoformat(value.replace("Z", "+00:00"))

snapshots.sort(key=lambda s: parse_time(s["evaluated_at"]))
```

Sorted as strings, `09:00:02.417305Z` would land before `09:00:02Z`, although it is later.